**Q: I heard an LLM judge needs 90% agreement with humans. My labelled set for our Claude API eval includes plenty of toss-ups. Do those count toward the number?**

The benchmark of roughly 90% applies to clear-cut cases, so measure it on those. Calibration means comparing the judge's verdicts with a few dozen cases that a human labelled independently and reporting the agreement. If the judge falls well below about 90% on the clear-cut ones, its prompt needs another iteration before its scores can steer changes to your prompt or configuration.

Report the figure even when it is good. For a taste metric graded by a judge, such as readability, the agreement number is what lets a cautious owner trust the metric at all.